**Trimming the member list of an experiments workspace on Claude Platform. Which people can't be taken out?**

Two groups: members who hold the organization admin role and members who hold the organization billing role. Neither can be removed from a Claude Platform workspace for as long as that organization role is theirs.

Their workspace access is inherited from the organization level. Organization admins automatically receive Workspace Admin access to all workspaces, and organization billing members automatically receive Workspace Billing access, which lets them view workspace billing information. The restriction is tied to holding the organization role. Organization users and developers are different, because they are explicitly added to each workspace, so your trimming applies to them.